Rubén Scott, a freelance journalist, spent twenty minutes rewording a message to Claude about a study he was covering and ended up with "I don't understand statistics." The sentence is polished but gives Claude nowhere specific to look.

Claude locates a misconception faster when the person front-loads what they already know. The output mostly reflects the input, so Rubén's effort is better spent describing his starting point than searching for ideal phrasing. "I understand basic probability but I can't follow base rate arguments" is a sharper opening, because it marks both where his footing is solid and where it gives way. The misconception usually lives in that gap between what clicks and what doesn't, and Claude Opus 5.5 works to understand a person's knowledge structure before trying to change it.